**Using Standard Schema, Organization API endpoints or the `updates` display mode from TypeScript**

A TypeScript developer who wants to pass Standard Schema definitions to Anthropic's SDK helpers, whether for structured outputs or for tools, needs the release dated 2026-08-26 or a later one. That same date is when calls to Organization API endpoints became supported and when the beta thinking display mode `updates` appeared. All three additions arrived together in anthropic-sdk-typescript, the Anthropic TypeScript SDK, as version 0.121.0.